At a small web agency, security lead Fatima wants every file write in Claude Code checked for security problems, packaged so that colleagues can install the check.

This matches the validation-plugin use case in the plugin-dev plugin's README, which has three steps:

1. Ask "Create hooks that validate all file writes for security". The hook-development skill, which covers event-driven automation, responds with examples.
2. Ask "Test my hooks before deploying". The tools for this step are `validate-hook-schema.sh` and `test-hook.sh`.
3. Ask "Organize my hooks and configuration files". The plugin-structure skill shows best practices.

The second step uses these commands:

```bash
./validate-hook-schema.sh hooks/hooks.json
./test-hook.sh my-hook.sh test-input.json
```

The first command validates the structure of `hooks.json`, and the second tests the hook script with sample input, so Fatima has both checks done before deployment.